While setting up a Zoom app for his consulting team, a developer reaches the step where he must pick permissions. The team wants Claude to browse and open whiteboards, and he needs the exact permission strings.

OAuth permissions of this kind are called scopes, and the `zoom-mcp/whiteboard` skill in the partner-built Zoom plugin (anthropics/knowledge-work-plugins) lists them for Zoom's Whiteboard MCP server. Reading takes two:

```text
whiteboard:read:list_whiteboards
whiteboard:read:whiteboard
```

The skill names a third scope separately, as write-capable Whiteboard metadata advertised by the gateway:

```text
whiteboard:write:whiteboard
```

For the browsing his team asked for, the skill's read workflow calls for a user OAuth token with the two read scopes, followed by calls to `list_whiteboards` and `get_a_whiteboard`.